For a frame to decorate a Zoom camera feed without hiding the person, its middle has to stay transparent. The Zoom plugin's branded frame sample, in Anthropic's knowledge-work-plugins repository, runs `clearRect` over a 1280x720 HTML canvas and paints a translucent bar along the bottom and a border around the edge. Its name tag sample draws on a 300x80 canvas and positions the result at specific coordinates. In both Zoom Apps SDK camera mode examples, the canvas content reaches the feed as the `imageData` argument of `drawImage`.

```javascript
await zoomSdk.drawImage({
  imageData: canvas.toDataURL(),
  x: 20, y: 620,
  width: 300, height: 80,
  zIndex: 2
});
```